A cloud engineer entered model IDs that contain her company's own prefix, plus an Amazon Bedrock ARN with the AWS account ID in it. She wants to know what form these take in usage data sent to Anthropic.

In Claude Desktop on third-party (3P), Claude Code's usage telemetry reports the model as a placeholder word or as the Claude model's name. The ID `acme/claude-opus-4-6`, for example, is sent as `claude-opus-4-6`.

Two kinds of data can carry the model ID exactly as she entered it: usage metrics for the organization's own reports, and usage telemetry from versions before Claude Desktop 20.24353.0. In those cases the AWS account ID in an Amazon Bedrock ARN is masked, and that masking requires Claude Desktop 18.19841.1 or later. She should check her fleet's installed versions against both numbers.